A grant writer on the Free plan keeps a long note of her funder's formatting rules and pastes it into every new chat with Claude. She wonders whether there is a better way, and whether it needs a paid subscription.

Skills fit this need. A skill extends Claude's capabilities by giving it access to specialized knowledge and workflows, such as her rules for assembling a proposal. She doesn't have to change plans, because skills are available on Free, Pro, Max, Ultra, Team, and Enterprise. The one requirement is that code execution must be enabled.

Her brother, a developer, can use skills outside the Claude apps too. They are available in Claude Code, and they are in beta for all API users who use the code execution tool.